**A Claude Code reply that stops and ends with a blocked-response message**

On Amazon Bedrock, a Claude Code reply can begin normally, break off partway, and close with a message about blocked content. The partial text that had already streamed remains in place and isn't removed. The closing words come from the blocked-response message set in your content filter's configuration. This is what happens when an Amazon Bedrock Guardrail blocks a response partway through.